Debugging the `openshell/` self-hosted sandbox demo in anthropics/claude-quickstarts, which runs sessions in NVIDIA OpenShell sandboxes, involves two gateway locations. For settings, look at the file that begins with `[openshell]` and `version = 2`, found at `~/.config/openshell/gateway.toml`. For what the gateway has logged, a Linux host provides it through the command `journalctl --user -u openshell-gateway`.